**A release note drafted in the middle of a deploy, event by event**

The agent calls a deploy tool (`agent.custom_tool_use`, event ID E1), and the session reports `session.status_idle` with `requires_action` and `event_ids: [E1]`. After `session.status_running`, the client's `user.message` asks for a release note, and an `agent.message` delivers the draft. A second idle event lists E1 again. Another `session.status_running` follows, then the client's `user.custom_tool_result` for E1, an `agent.message` with the outcome, and `session.status_idle` with `end_turn`. A reply arriving before the result is possible but not guaranteed; this is just one correct order for Claude Managed Agents (beta) async tools.